**Rule of thumb I've been using: if the executor calls the advisor often by itself, a reminder is bound to do damage. True?**

Not always. Anthropic tested a turn-2 nudge (a user message reminding the executor model to consult the stronger advisor model through the beta advisor tool) on a browse workload whose baseline call rate was already 86 percent. Advisor use went up and task performance did not fall. The drop Anthropic saw came on workloads where the first advisor call normally arrived at turn 7 or later, where the nudge correlated with 3 to 4 percentage points lower performance. Measure when your own executor first calls the advisor before deciding, and don't nudge Opus executors, whose pass rates fell slightly.